# How to stream a message thread on the Claude Messages API

Message threads (beta) let the Messages API hold a conversation on the server for a short time. A *create* request carries the full conversation and `"thread": {"type": "create"}`. Each *continue* request carries only new messages and names the previous response `id`. To *replay* is to send your own full copy of the conversation in a new create request. Every request needs the beta header `message-threads-2026-08-12`.

**1. Record the id early, use it late.** The response `id` shows up in the `message_start` event. Hold it until `message_stop` arrives, because a continue request that goes out sooner can get a 404.

**2. Retry a broken continue stream once more as it was.** When the connection drops before `message_stop`, resend the identical continue request. Should the API answer `thread_already_continued` or `thread_continue_in_flight`, switch to a replay.

**3. Resume a paused turn with no messages.** After a response that stops with `pause_turn`, send these fields in the continue request:

```json
{
  "thread": {"type": "continue", "previous_message_id": "<paused response id>"},
  "messages": []
}
```

A new `user` message doesn't belong in a request while the turn is paused. On a 404, replay, and keep the paused response in what you send.

**4. Handle schema failures yourself.** If the request uses a schema or strict tools, output that never matches it ends as an `error` event on a stream, or as `stop_reason: "schema_enforcement_failed"`. The API might not store that response, although the SDK's thread helper can keep it. In a loop you wrote, omit the response from your history and open a new thread without it. Don't wait for a 404 to tell you.